**A commit that produces a patch release**

A push to `main` that changes `_cli_version.py` under the message `chore: bump bundled CLI version to X.Y.Z` leads to a new patch release of the Claude Agent SDK for Python. This holds for every version bump of the CLI bundled with the package. A typical commit log afterward looks like this:

```
ccdf20a chore: bump bundled CLI version to 2.1.25
baf9bc3 chore: release v0.1.25
```

This path, more common than the manual one, is called the automatic release.